**Do I have to run `/clear` after switching output styles in Claude Code?**

*Habit of mine: change the style, then `/clear` so it takes effect. I lose my conversation each time. Still needed?*

Not on Claude Code v2.1.251 or later. When you change the output style mid-session, Claude follows the new instructions for role, tone, and response format starting with the next message you send. Your habit matches the older behavior: before v2.1.251, a newly selected style applied only after you ran `/clear` or started a new session. If you're still on one of those earlier versions, that step remains necessary. A separate case is creating or editing a style file during a terminal session, which calls for a restart.